A freelance designer hands her Linux laptop's terminal over to a client project and signs in to Claude Code with a different account. Right after the sign-in, a line appears: `Sign in again to take your previous account or API key off the config file.` She wonders whether her old details are gone.

They may not be. Claude Code shows this warning when an account used earlier could still be stored in `~/.claude.json`. On Linux or Windows, an API key may also remain in that file if a Console login created one.

The remedy is a second sign-in from the shell:

```bash
claude auth login
```

Had she been switching to a Console account, the command would take a flag:

```bash
claude auth login --console
```